The design-system skill in Anthropic's Design plugin describes a design system as having three parts. Design tokens come first: they are the atomic values that define the visual language. Components are the second part, defined as reusable UI elements. Patterns make up the third, and the skill characterizes them as common UI solutions that combine components.